Months ago, Beatriz saved a handful of variables in Claude Desktop so that every coding session on her data pipeline would start with them. After an update, some of them no longer reached her sessions, and she wondered whether her saved values had been corrupted.

Claude Desktop v6.28899.2 (2026-11-19) changed Code sessions to start without environment variables that can change how Claude Code loads. Saved variables of that kind are left out when the session starts. The environment editor names any such variables that the person saved and says where to move them. Beatriz doesn't need to find the affected ones by trial and error: she opens the environment editor, reads which of her variables it names, and moves them to the place that it gives.